A bike-share company has an agent rebalance its station forecasts every hour, and a second job reads the results at exactly two minutes past. Some hours the forecast isn't there yet, even though the listed fire time has passed.

This is expected behavior for a scheduled deployment in Claude Managed Agents (beta header `managed-agents-2026-04-01`), the feature that starts an agent session on a cron schedule. The deployment's `schedule.upcoming_runs_at` field shows the configured schedule exactly, but execution is jittered to distribute load. The delay can reach 15% of the interval between runs, with a floor of 5 seconds and a cap of 9 minutes. For an hourly schedule, 15% of 60 minutes is 9 minutes, so a run may start that late. The developer should use `upcoming_runs_at` to confirm that the cron expression parsed as intended, and should not set the downstream deadline on the assumption that the run begins at the listed timestamp.